**Moving one agent forward without disturbing a coordinator's others**

Pointing a multiagent setup at one agent's new version should leave the remaining agents where they were. Two precautions achieve that in the Claude Managed Agents beta on Amazon Bedrock. Include all of the listed agents in the request, since the list you send replaces the saved one. Repeat the version that each unchanged entry already names, since omitting it advances that entry to the agent's latest version. Both precautions apply to the update of the coordinator, and the value to preserve on each entry is its `version` field.